**Listing my message batches in Java gives me a page object. What's the easiest way to go through all of them without tracking pages?**

Call `autoPager()` on the page. In the Anthropic Java SDK, this method goes item by item through the results of every page and fetches more pages as they're needed. It works as an Iterable in a for-each loop, or as a Stream:

```java
import com.anthropic.models.messages.batches.BatchListPage;
import com.anthropic.models.messages.batches.MessageBatch;

BatchListPage page = client.messages().batches().list();

for (MessageBatch batch : page.autoPager()) {
    IO.println(batch);
}

page.autoPager()
    .stream()
    .limit(50)
    .forEach(batch -> IO.println(batch));
```

The Stream version here stops after 50 batches. `IO.println` is JDK 25 style, so use `System.out.println` on earlier Java versions.